How small can text go in a document that follows the sample brand rules for the made-up Acme Corporation? On screen, the floor is 14px for body text and 12px for captions. On paper, it is 11pt for body text and 9pt for captions. These four minimums come from the Font Sizes list under Accessibility Standards in the REFERENCE.md file of the applying-brand-guidelines skill, published in Anthropic's claude-cookbooks GitHub repository.